The current Claude lineup includes three models besides Claude Sonnet 5.6, each with a 1M-token context window and 128K max output. Prices are input / output per million tokens. Claude Fable 5.2 is $8 / $40, with adaptive thinking always on, default `effort` of `high` and a June 2026 knowledge cutoff. Claude Opus 5.6 is $4 / $20, also always on, with `medium` and October 2026. Claude Haiku 5.5 starts from $0.10 / $0.50, with adaptive thinking, `medium` and June 2026. Adaptive thinking lets the model decide how much to think.